**An obscure language, encoded output and repeated refusals**

Consider an agent on Claude Fable 5.1 that maintains code in a rarely used language and has one tool whose results arrive as base64-encoded data. Harmless steps sometimes end in `stop_reason: "refusal"`, and both features of the setup can contribute to these safeguard false positives. For the unfamiliar language, the remedy is explanation of what it is and how it functions, which documentation access can supply. For the encoded results, the recommended remedy is removing the base64-returning tool.